**How to exclude a role from Inference hooks**

In a Claude Enterprise organization, Inference hooks hold prompts and tool calls until your AI security server returns an allow or deny verdict. An exclusion leaves certain members out of that inspection. Changing exclusions requires identity management permission.

1. On the Inference hooks settings page, find **Who is inspected** and turn on **Limit by role**, the switch that governs everything in that section.
2. Leave **Inspect** on its starting value, **Everyone except excluded roles**.
3. Open the role selector, whose placeholder reads **Select roles to exclude**, and pick roles. The list begins empty, which means every governed request is inspected until you add one. It offers only custom roles that your organization created, so built-in roles don't appear.
4. Use **Manage roles** to reach the roles admin page and control who holds each role.
5. Confirm that each person you intend to leave out is set to **Custom roles**. Being assigned an excluded role has no effect for a member who is set to something else.

An exclusion applies to a user's interactive sessions. It also reaches file checks, a beta part of Inference hooks: with **Check files** on, a member who is left out has uploads pass without a file check, and your file size limit doesn't apply to that member.

Edits to the exclusion list appear in your organization's Activity Feed as role permission changes, under the names `rbac_role_permission_added` and `rbac_role_permission_removed`.